While reading proxy logs, Kofi notices that Claude's traffic vanished for an afternoon, yet no user complained. That was the afternoon the web server hosting his proxy rules script was down.

His devices run Claude Desktop on 3P with a PAC (proxy auto-configuration) script pinned through `egressProxyPacUrl`, supported in version 1.44121.1 or later. If the pinned script cannot be downloaded, the app connects directly and the agent, the Claude Code engine that sends inference requests, gets no proxy. The fallback is silent, so on a network that permits direct connections the traffic bypasses the proxy.

If that isn't acceptable, Kofi should combine the key with network-layer egress rules that block the direct route. The fixed-address key, `egressProxyUrl`, fails differently: with an unreachable proxy, requests fail and the app does not fall back to a direct connection.